**I'm new to the Claude API's organization endpoints and I'm writing an onboarding script. My assumption is that I can drop a new user into any of our RBAC groups with an API call, including the ones our identity provider set up. Is that correct?**

Only partly. The Add RBAC Group Member endpoint does add a User to an RBAC Group, using a POST request with the group's ID in the path:

```
POST /v1/organizations/rbac_groups/{rbac_group_id}/members
```

The exception is the case you mentioned. Groups provisioned by an identity provider have the source type `"scim"`, and their membership cannot be modified via the API. Your script therefore can't use this endpoint to add anyone to a `"scim"` group.